Admin controls for desktop extensions let Owners and Primary Owners of Team and Enterprise plans manage team access to desktop extensions, the packaged local MCP (Model Context Protocol) servers in Claude Desktop. There are two controls. The first enables or disables public desktop extensions, with an allowlist deciding which specific ones members can access. The second uploads custom desktop extensions that the team can install in one click. Enterprise policy controls at the user-machine level override these in-app controls.